**`AnthropicMultiModal`: import and construction**

`AnthropicMultiModal` is LlamaIndex's Anthropic multi-modal LLM class, used from Python to have Claude understand and reason about images. The Claude Cookbook notebook "Multi-modal" (March 2024) imports it from the module `llama_index.multi_modal_llms.anthropic` and creates an instance named `anthropic_mm_llm`. The only argument that the notebook passes is `max_tokens=300`.

```python
from llama_index.multi_modal_llms.anthropic import AnthropicMultiModal

anthropic_mm_llm = AnthropicMultiModal(max_tokens=300)
```